# How to publish a Client ID Metadata Document for an MCP client

A Client ID Metadata Document lets a Model Context Protocol (MCP) client identify itself to an authorization server that it has never dealt with, which is a common situation in MCP. The client's identifier is an HTTPS URL, and a JSON document describing the client lives at that URL. These steps follow version 2026-07-28 of the MCP authorization specification.

**1. Pick the URL.** It becomes the `client_id`. It MUST use the "https" scheme and MUST contain a path component, as `https://example.com/client.json` does.

**2. Write the JSON.** Three properties are the required minimum: `client_id`, `client_name` and `redirect_uris`. The example in the MCP specification adds several more:

```json
{
  "client_id": "https://app.example.com/oauth/client-metadata.json",
  "client_name": "Example MCP Client",
  "client_uri": "https://app.example.com",
  "logo_uri": "https://app.example.com/logo.png",
  "redirect_uris": [
    "http://127.0.0.1:3000/callback",
    "http://localhost:3000/callback"
  ],
  "application_type": "native",
  "grant_types": ["authorization_code"],
  "response_types": ["code"],
  "token_endpoint_auth_method": "none"
}
```

**3. Host it.** The document MUST be served from an HTTPS URL.

**4. Compare the two strings.** The client MUST ensure that the `client_id` inside the document matches the document's URL exactly. For the example above, the file has to be reachable at `https://app.example.com/oauth/client-metadata.json`.

**5. Decide on client authentication.** The example sets `token_endpoint_auth_method` to `"none"`. A client MAY use `private_key_jwt` to authenticate, for instance on requests to the token endpoint. That option needs appropriate JWKS (JSON Web Key Set) configuration, which Section 6.2 of the IETF draft "OAuth Client ID Metadata Document" describes.